**Local folder marketplaces and dependency constraints in Claude Code**

A local folder marketplace is a Claude Code plugin marketplace added by its folder path. For a plugin that such a marketplace references by a relative path, version constraints on that plugin, such as `~2.1.0`, resolve against the folder's own git tags, provided the folder is a git repository. A folder that isn't a git repository has no tags to look up. In that case Claude Code installs the dependency from the current contents of the folder.